**Q: Claude Code is showing `hooks module not loaded` for one of my plugins. I also found a post quoting `hooks module did not load`. What do those messages tell me about the plugin?**

Both wordings tell you the same thing: the Claude Code plugin involved is a mod. That determines where to troubleshoot. These two messages are covered in Claude Code's guidance for mods, under "The mod doesn't load", separately from general plugin errors such as a mistyped `/plugin` command or a missing marketplace. Whichever of the two messages you see, approach it as a mod that isn't loading.